**I store `transparency_log_leaf_index` with each event and set my `committed` column to true when it's present. Any problem with that?**

There is one: the field is a pointer, and its presence proves nothing. On an Access Transparency event from the Activity Feed, `transparency_log_leaf_index` gives the event's position in your organization's transparency log (beta), counted from zero. A value of `4` points to the fifth leaf.

Flip your column only after verifying an inclusion proof. That proof shows the specific event is present at its position under a checkpoint, the signed statement of the log's origin, size and root hash. Keep storing the index, since it tells you which position to check, but always verify inclusion before treating the event as committed in the log.